**Information loss in context compaction**

Context compaction replaces an agent's conversation history with a summary, and summaries inherently lose some information. In the Claude Cookbook's customer support example (November 2025), built on automatic compaction in the Anthropic Python SDK, ticket IDs, categories, priorities, teams, outcomes and progress status were retained. Full knowledge base article text, complete drafted responses and detailed classification reasoning were lost. For a ticket queue this is usually acceptable, since completion records are what later steps need.